**`evals/evals.json` in Agent Skills**

The file `evals/evals.json` lives inside a skill's directory and stores the test cases used to evaluate that Agent Skill. At the top level it has `skill_name` and an `evals` array. Each entry in the array carries an `id`, a `prompt`, an `expected_output` describing success, and `files` listing the input files.

```json
{
  "skill_name": "csv-analyzer",
  "evals": [
    {
      "id": 1,
      "prompt": "I have a CSV of monthly sales data in data/sales_2025.csv. Can you find the top 3 months by revenue and make a bar chart?",
      "expected_output": "A bar chart image showing the top 3 months by revenue, with labeled axes and values.",
      "files": ["evals/files/sales_2025.csv"]
    }
  ]
}
```